**Q: Do I have to type the slash command to start meeting prep in Claude for Financial Advisors, or will plain English work?**

The slash command is only one of the triggers. The `pre-meeting` skill in Anthropic's Claude for Financial Advisors plugin, which builds a prep document for a client review meeting, lists six trigger phrases:

- "pre meeting"
- "/pre-meeting"
- "prep for [client]"
- "quarterly review prep"
- "get me ready for my meeting with [client]"
- "client meeting tomorrow"

The bracketed [client] stands for the client's name, so "prep for the Harringtons" matches the third pattern just as "/pre-meeting" matches the second.